**`<component> path escapes plugin directory`**

Claude Code reports `<component> path escapes plugin directory` when a path in a plugin's manifest, `plugin.json`, resolves outside the plugin root. The path is dropped. Manifest paths are relative to the plugin root and start with `./`. This message differs from `commands path not found`, which Claude Code shows when it resolves a path against the plugin root and finds nothing there.